At the start of every task, personal trainer Sofia pastes in a note about how she likes her schedules laid out. She also finds that Claude hasn't retained the knee injury she mentioned in chat.

Claude's memory explains both points. Claude Cowork in the cloud shares the memory used in chat, so Claude can begin from what it already knows about how she works. By default, Claude doesn't save topics some people consider sensitive, such as health information. To change that, Sofia turns on Include sensitive topics in memory in Settings > Your Claude, or in Settings > Memory in the older Settings layout. Some information is never saved, including government ID numbers, criminal history, financial account numbers, and immigration status. She can view, edit, and delete what Claude remembers at any time.